**Review comments on a draft plan to retire an MCP feature**

A contributor drafted a plan for retiring a Model Context Protocol (MCP) feature. The reviewer checked it against SEP-2596, the Final Process SEP on feature lifecycle created 2026-04-17. A SEP is the project's community-reviewed proposal.

> "No separate status is needed. The field is in a Current revision, and readers can infer its future from that."

They can't. Draft, Current and Final come from the versioning guide and describe how editorially mature a whole revision is. None of them reveals that a particular field or message is on its way out, which is why SEP-2596 gives features their own Active, Deprecated and Removed states.

> "We must ship the replacement one revision early, then deprecate in the next."

That extra revision is unnecessary. The deprecation has no effect until its revision is released, and a twelve-month minimum window follows. A replacement introduced in that same revision is proven over the window.

> "We will file one SEP to deprecate and another to remove."

Please drop the second. Community review belongs on the decision to retire and on the migration path, and the deprecation SEP carries both. Once it is Final, removal is a commitment and the earliest date is fixed, so carrying it out needs no SEP.

> "If we change our minds, maintainers can formally extend the window or restore the feature with a quick edit."

This is where another SEP does apply. After the deprecation is Final, a further SEP is for changes to the committed outcome. There are three such cases: extending the window, restoring the feature, and shortening the twelve-month floor because of a security risk. Simply leaving a feature Deprecated beyond the minimum remains within the Core Maintainers' discretion.